**Q: My Claude Managed Agents coordinator only delegates to itself right now. How do I bring in a lower-cost helper using the Python SDK?**

Create a second agent on a smaller current-generation model, with a narrow `system` prompt and only the tools it needs. Then list its ID next to `{"type": "self"}` in the coordinator's roster, the `predefined_agents` list under `subagents`. Managed Agents is in beta.

```python
worker = client.beta.agents.create(
    name="Web researcher",
    description="Low-cost, read-only researcher for one well-scoped question.",
    model="claude-haiku-5-5",
    system="Answer exactly the question you are given, with a source for every claim.",
    tools=[{"type": "agent_toolset_20260401",
            "default_config": {"enabled": False, "permission_policy": {"type": "auto"}},
            "configs": [{"name": n, "enabled": True} for n in ("read", "glob", "grep", "web_fetch", "web_search")]}],
)

multiagent = {"type": "multiagent_20261001",
              "subagents": {"type": "enabled", "predefined_agents": [worker.id, {"type": "self"}],
                            "inline_agents": {"type": "disabled"}},
              "workflows": {"type": "enabled", "predefined_agents": [worker.id],
                            "inline_agents": {"type": "disabled"}}}
```

Pass that `multiagent` value when creating the coordinator.